**Three mistaken assumptions when Kubernetes federation grows beyond one workload**

Workload Identity Federation (WIF) lets pods on self-managed Kubernetes clusters obtain Claude API access tokens. Three resources are involved: a federation issuer that represents the token signer, a federation rule that matches tokens, and an Anthropic service account that the rule targets. The assumptions below concern what happens as more namespaces and clusters join.

*"A new namespace just means loosening the existing rule."* Suppose `inference` already has access and `batch` now needs it. Widening the one rule to span both is the wrong move. Give `batch` a federation rule of its own and a distinct Anthropic service account as that rule's target, and repeat the pattern for each further namespace.

*"Clusters with the same issuer URL can share one issuer."* In `inline` mode, the JWKS (the set of keys that validates token signatures) is pasted into the issuer, and Anthropic only compares `issuer_url` with the token's `iss` claim without contacting it. When several clusters report an identical URL, keep each inline issuer scoped to a single cluster. Register every cluster's JWKS as its own issuer, and set each rule's `issuer_id` to that cluster's issuer alone.

*"Inline keys are a one-time setup."* They have to be updated whenever the cluster rotates its service account signing key. A mismatch between the registered JWKS and the cluster's keys is the Kubernetes-side cause seen most often behind failed exchanges. The repair for an `inline` issuer is to fetch the keys again and update the issuer with them:

```bash
kubectl get --raw /openid/v1/jwks
```

With one issuer per cluster, run the command against the affected cluster and update the issuer registered for it.